Golden Hour, a theme in the theme-factory skill of Anthropic's anthropics/skills repository, gives each of its colors a role. Mustard Yellow, hex code `#f4a900`, is labeled the "Bold primary accent." Terracotta, hex code `#c1666b`, is labeled the "Warm secondary color." These are the first two entries in the theme's four-color palette.